A growth marketer at a subscription app is preparing a slide on whether AI features go along with users coming back. She wants retention figures with a comparison group, and any caveat that belongs next to them.

Notability reported cohort data for Notability Learn, its study layer that uses Claude to make flashcards, quizzes and summaries from a student's notes. In an April 2026 cohort:

- 85% of Learn users returned the following week, against a 58% baseline.
- 57% of Learn users were still active at week eight, versus 37% across all Notability users.

The caveat comes from Notability itself. Matt Todd, a Senior Engineer there, said that "Students who reach for Learn are already more motivated than the average note-opener." The slide should carry that remark alongside the percentages.